Lucía is building a small dashboard for the managers of a food delivery startup. One panel should show which target records exist in a given part of the organization's Claude setup. For now she copies them into a JSON file by hand each Monday.

The panel can read live data through the Anthropic TypeScript SDK, whose beta `list` method returns the targets of a Claude Tag bundle. A bundle is an organization-level Claude Tag resource, and targets are nested under it.

```ts
const page = await client.beta.organization.claudeTag.bundles.targets.list(
  bundleID,
  { ...params },
);
```

The variable `client` is the SDK client, `bundleID` names the bundle to inspect and `params` stands for the request parameters. The request goes to GET /v1/organizations/claude_tag/bundles/{bundle_id}/targets. Lucía types the result as `BetaClaudeTagBundleTargetsPageCursor`, the page type that this method returns.